A revoked API key gets a 401 from the Claude API, which the Python SDK (`anthropic` package) and the TypeScript SDK (properties of `Anthropic`) both surface as `AuthenticationError`. A key lacking permission for a resource gets a 403, `PermissionDeniedError`. A badly formed request (400) is `BadRequestError`, a missing resource (404) is `NotFoundError`, and a clash with a resource's current state (409) is `ConflictError`. Status 413 maps to `ContentTooLargeError`, 422 to `UnprocessableEntityError`, and 429 to `RateLimitError`.